**The Eligibility list version control**

**Eligibility list version** is the Claude Console control involved in recording that a customer matched the Enterprise Frontier Safeguards (EFS) eligibility list. When the control is missing, the Console can't record a list match, so mark a customer you found on the list with the API. When the control is present but the version you matched against isn't offered under it, first match the customer against the newest eligibility list.